A filing left out of a Claude due-diligence upload does not announce its absence. If the clinical trial protocol is omitted, the trial-design analysis in Claude's research memo has nothing behind it. If the 10-Q is omitted, no document is present that could contradict the guidance in the 10-K. Findings that span documents surface only when those documents are in Claude's context at the same time, so the complete filing set should be attached in one message.